**Q: I'd rather write the integration myself than have it generated. What's the checklist for adapting Claude for commerce manually?**

There are three steps when you adapt the Claude for commerce reference without its Claude Code plugin:

1. **Implement the backend interface.** The shopping agent and the merchant agent each reach your systems through their own backend interface. Implement the one you need over your services.
2. **Switch off what you lack.** The configuration flags turn off systems you don't have, and their tools and prompt lines drop out. A merchant agent for a store with no campaign system is one such case.
3. **Set the identity.** Supply your brand name, assistant name, and voice.

The blueprint is a reference implementation to fork and adapt, not a supported product or hosted service.